**Q: Hi, I'm putting together my first TRES Finance export call. What do I have to send along with it?**

The `tres-report-create` skill in the TRES Finance plugin for Claude Code says always to include four export parameters. `exportFormat` is the report's UPPER_CASE catalog value. `exportName` is a descriptive, unique name, used later to match the report when polling. `currency` is `"usd"` unless told otherwise. `outputFormat` is `"CSV"` for downstream analysis or `"XLSX"` if the user wants a spreadsheet.

```json
{
  "exportFormat": "BASIC_RAW_TRANSACTIONS",
  "exportName": "Transaction Ledger Q1 2025",
  "currency": "usd",
  "outputFormat": "CSV"
}
```

Date-ranged LEDGER and AUDIT_LOG reports add `timestamp_Gte` and `timestamp_Lte`. The Login History query, `loginHistoryExport`, has a different shape and takes no currency.